**Comparing a branch with something other than the default branch**

A feature branch meant for `develop` can be reviewed against `develop`, even when the local clone has no copy of that branch: Claude Code retrieves the base from `origin`. Mistyping the name produces an error that proposes the nearest matching branch name. In ultrareview, the multi-agent cloud review that Claude Code offers as a research preview, you choose the base by writing its name after the command:

```text
/code-review ultra develop
```